Some customers of a wine-pairing app built on Claude have complained that suggestions feel generic. The developer has changed the system prompt six times this month and cannot tell whether any version helped, because nothing measures the answers.

Starting the `/claude-api hillclimb` flow would be premature here. That flow improves an app by running a fixed eval, reading failures, making a change and running again, and it stops at its first step when no eval script exists. Changing an app with no eval is only editing and hoping.

The right starting point is `/claude-api build-eval`. Hill-climbing begins once that flow has yielded two things: a script that runs the pairing app on fixed prompts and prints a score, and a baseline number, the score before any change. The final result is later reported against that starting point.